Billing for an advisor consultation in Claude Managed Agents (beta) uses the rates of the advisor model, which the session's primary thread consults for guidance. Every consultation sends the primary thread's conversation so far as input, so one that happens late in a long session uses more input tokens than an early one. Prompt caching on the advisor's side is automatic and has no setting. Amazon Bedrock doesn't offer advisor models.